Production deployment of a Claude Code self-hosted environment involves security hardening, network egress configuration, and git credentials. The runner, which is the program that executes cloud sessions inside the organization's network, makes outbound connections only and authenticates to the git host with credentials that the deployment provides. The Claude Code documentation supplies Kubernetes and Compose recipes for this stage, along with known issues and troubleshooting. Self-hosted environments are off by default and in public beta on Team and Enterprise plans.